A higher score on Anthropic's internal defect-search benchmark came at a clear price. Paying 2.2 to 3.4 times what the setup with Claude Sonnet 5.5 subagents cost bought 3.2 to 7.5 more points. Measured against a solo Claude Opus 5.5 at `high` effort, the premium was 1.5 to 2.4 times for a gain of 1.6 to 5.9 points. Those ranges belong to one model working without subagents across efforts `low` through `high`: Claude Fable 5.2.